**Why does the inventory agent tutorial rewrite `ask()` halfway through?**

*I skimmed Anthropic's tutorial for the Claude API (Python, `claude-opus-5-6`) and saw two versions of the same function. What changes?*

Version one makes a single request. `send()` is the helper that calls `client.messages.create` and prints the blocks:

```python
def ask(question: str) -> None:
    print(f"> {question}")
    messages.append({"role": "user", "content": question})
    send()
```

Asked whether product MUG-7 will sell out, the program prints a `tool_use` for MUG-7 and stops. No answer appears, because nothing runs the lookup or returns its result.

Version two puts `send()` inside `while True`. Each pass appends `response.content` as the assistant message, breaks if `response.stop_reason != "tool_use"`, and otherwise appends the tool results as a user message. With those results, Claude can finish the answer.